Last week an editor's admin shut off a distracting content site for the newsroom's Slack channel. Today Claude opened an article from that very site and summarized it, and the editor assumes the setting never saved.

The setting may well be in place. In Claude Tag (Claude in Slack), a domain block stops requests that the channel's sandbox sends through Agent Proxy. In an Anthropic-hosted environment, pages Claude opens with its built-in fetch tool follow the environment's network access setting, and a block doesn't apply to them. The environment is the compute configuration that the channel's sessions run in. To keep the fetch tool from opening the host in new sessions, the admin gives the environment that the channel's sessions use a network access level below **Full access** that leaves the host out. A change to an existing environment reaches every channel running on it.